Labeling unidentified external addresses and loading them back into TRES starts with a spreadsheet: a two-tab XLSX made up of import-ready Contacts and Address details. The TRES Finance plugin for Claude Code builds that file with its `tres-export-3rd-party-contacts` skill, which takes the addresses from `accountTxsSummary`, deduplicates them and orders them by activity.